"We didn't realize what the right level of detail was going to be for that plan," said David Loker, VP of AI at CodeRabbit, in an Anthropic article dated May 27, 2026. Too little detail let the coding agent supply its own assumptions, reviving the very issue that planning was introduced to fix. Too much detail meant a plan was outdated as soon as the codebase changed. The team reached a workable level of abstraction through iteration, and what enabled it was CodeRabbit's eval harness for plan quality.